The HTTP hook in Claude Code, a handler with `"type": "http"` that posts event data to an endpoint, adds four fields of its own to the common fields that all hook types share. `url` is required. `headers`, `allowedEnvVars`, and `onFailure` are optional. A condition applies to `url`: when the Bash sandbox is on, the URL's host has to be added to `sandbox.network.allowedDomains`. For `https://hooks.example.com/pre-tool-use`, that host is `hooks.example.com`.